Google Search Console by PaidSync.ai, a plugin in the Claude marketplace, offers two ways of working. One is to use the Search Console exports that the user supplies. The other is to work live through the PaidSync connector, which comes bundled with the plugin. Either route supports the plugin's Search Console skills for site owners and SEOs.